# How to go from a CSV file to a Slack bot with Claude Managed Agents

Two notebooks in the Claude Cookbooks fit together as one path: the first builds a data analyst agent, and the second puts that agent in Slack. Both use Claude Managed Agents, the runtime that Anthropic hosts for stateful, tool-using agents. In it, an agent and a sandboxed environment are defined once and then run in sessions, which persist files, tool state and conversation across turns.

**Part one: build the analyst.** Open `data_analyst_agent.ipynb`. The agent it builds reads a CSV and produces a narrative HTML report, using pandas and plotly. The notebook has four steps:

1. Configure an environment and an agent.
2. Mount a dataset.
3. Stream the run.
4. Retrieve the artifacts that the agent generated.

**Part two: wrap it in Slack.** Open `slack_data_bot.ipynb`, which takes the agent from the first notebook and places a Slack bot around it. A user mentions the bot and supplies a CSV, and the report comes back in the thread.

**What happens on a reply.** Replies in the thread continue the same session. Because a Managed Agents session keeps its files, tool state and conversation from turn to turn, a follow-up message reaches a session that still holds the earlier exchange.